**Cache-read price and the size of the saving**

The cache-read price, what a model charges for input tokens served from the prompt cache, helps set how much caching saves, and it differs by model. Anthropic's Claude Sonnet 5.5 triage sessions saved 86%, a factor of 7.3, at list prices as of October 12, 2026. At that model's launch cache-read price of $0.20 USD per million tokens, the same recorded sessions saved 82%.